The `maintenance` IAM role, one of seven in Enterprise Frontier Safeguards (beta) customer-owned storage on Amazon S3, lets Anthropic read and write objects under `slab/`, `media/`, and `slab-manifest/` and add delete markers to them. It also reads the bucket's configuration and the inventory reports under `inventory/`. Listing is allowed on all four of those prefixes, and the role can list unfinished multipart uploads anywhere in the bucket. It never removes an object version. On the bucket's KMS key, it has `kms:GenerateDataKey` and `kms:Decrypt`.